**Stacks built from more than one Compose file**

When a Docker Compose deployment of self-hosted Claude Managed Agents adds files such as `docker-compose.egress.yml`, the upgrade terminal has to know about each of them. The base `docker-compose.yml` belongs in the list too, and so does any `docker-compose.override.yml`. The list is joined with colons and exported as `COMPOSE_FILE`, for example `export COMPOSE_FILE=docker-compose.yml:docker-compose.egress.yml`.